# Troubleshooting: cache reads stay at zero on the Claude API

**Symptom.** An application sends repeated requests with the same system prompt and tools, yet the cache-read token count in each response's usage never rises above zero. With prompt caching working, later calls would show the whole prefix (the unchanging opening part of the prompt) as read from cache.

**Check 1: is caching on?** Without `cache_control`, reads are always zero. The quickest way to enable it is top-level auto caching, which means passing `cache_control={"type": "ephemeral"}` on the request. The API then puts one breakpoint, the marker that ends the cached prefix, after the last cacheable block and advances it as the conversation grows. Savings still depend on a stable prefix.

**Check 2: does the prefix change?** The most frequent cause is a dynamic value in the system prompt or in a tool description. Timestamps, request IDs and user names are typical. The prompt can look identical to a person reading it, but the cache key differs on each call.

**Fix.** Make the static prefix byte-stable and move anything volatile below the breakpoint. With the Anthropic Python SDK, where `MODEL`, `TOOLS`, `SYSTEM_PROMPT` and `question` are your own values:

```python
import anthropic
from datetime import datetime

client = anthropic.Anthropic()

r = client.messages.create(
    model=MODEL,
    max_tokens=512,
    tools=TOOLS,
    system=[{"type": "text", "text": SYSTEM_PROMPT, "cache_control": {"type": "ephemeral"}}],
    messages=[{
        "role": "user",
        "content": f"[session_started={datetime.now().isoformat()}]\n{question}",
    }],
)
```

The model still receives the timestamp, now in the user turn, and the static text is no longer reprocessed at full price on every call.

**Confirm.** Make two calls and compare their usage. The first should write the prefix and the second should read it back.